# Diagnosing a 404 while reading a project tag key

A `404` that comes back when you try to read one of your organization's claude.ai tag keys has two causes worth checking. Look first at the headers: without `anthropic-beta: ce-project-tags-2026-10-09`, the request gets `404`. Then consider the organization itself, since one that lacks access to project tags receives the same status. Access is a beta for eligible Claude Enterprise organizations. Both conditions apply to the Claude API's Get Project Tag Key endpoint at `GET /v1/organizations/apps/project_tag_keys/{project_tag_key_id}`.